**Our alerting pages us twice for every failed workflow run, with the same error text both times. Is the server duplicating events?**

You are seeing two different events that share one error. In Claude Managed Agents (beta), a dynamic workflow run that ends with `result.type: "error"` produces this sequence:

1. `workflow_run.error` arrives first.
2. `workflow_run.status_ended` follows, with the same error under `result.error`.

Deduplicate the alert by `workflow_run_id`, but keep tracking the run until `workflow_run.status_ended` arrives, since that is always the run's last status event. Don't solve the double page by ignoring `workflow_run.error` altogether. That event also reports starts that the server refused, with `workflow_run_id` set to `null` when no run was created.